`toolrunner.NewBetaToolFromJSONSchema` builds the tools that the Go SDK's session tool runner executes for a Claude Managed Agents session. Each tool it builds goes into the `Tools` field of `anthropic.SessionToolRunnerOptions`, whose type is `[]anthropic.BetaTool`. One naming rule applies: a tool has to carry the same name that it has on the agent.

```go
anthropic.SessionToolRunnerOptions{
    Tools: []anthropic.BetaTool{runTests}, // from toolrunner.NewBetaToolFromJSONSchema, named as on the agent
}
```